The request succeeds and rows come back, yet a ski resort's reporting script throws a lookup error when it reads the label called `lodge` from each row. An administrator originally created that label as `Lodge`.

This follows from how the Usage and Cost Analytics API handles case in project tags (beta, header `analytics-usage-cost-2026-08-24`). In a report request, keys aren't case-sensitive, so `group_by[]=tags.claude_project[lodge]` works. Rows, however, show a key as it's stored, which can differ from the spelling sent. The script has to read the value with the stored key, `Lodge`.

An Enterprise Admin API key with the `read:project_tags` scope can list the organization's tag keys as they're stored, which settles the spelling.

Values behave differently from keys. They are case-sensitive in a request, so a filter for `summit` doesn't match usage tagged `Summit`.